**I saved a stdio server in the MCP Inspector, and now its `env` values in `mcp.json` are blank. Did it lose my API key?**

The key is still there. When the MCP Inspector saves a server entry, each `env` key remains in `mcp.json` with an empty value, and the real value moves to the Inspector's secret store, the separate place where it keeps credentials.

That store holds these items:

- OAuth tokens the Inspector has acquired: access, refresh and identity provider (IdP) session tokens
- each server's OAuth client secret
- the enterprise IdP client secret entered in Client Settings
- the `env` values of every stdio server

An entry's `headers` are handled differently: they are not moved and stay in `mcp.json` as written.